**Finding the parent channel's identifier**

A parent channel is one of the levels that can be reported as the origin of `enabled` (whether Claude is on) or `environment_id` (the environment for Claude's sessions) in the Anthropic Terraform provider. Its identifier begins with `slch_` and is a read-only string. The attribute carrying it is named `slack_channel_id`, although here it refers to the parent. In the `anthropic_beta_claude_tag_slack_workspace` resource, look for that attribute inside these two blocks:

```text
sources.enabled.slack_parent_channel
sources.environment_id.slack_parent_channel
```